**How to attribute Claude API spans to an end user, a workspace and an organization**

OpenTelemetry spans from the Claude API and the Anthropic SDK carry attributes that show whom the work was for. The attribute prefix tells you where a name comes from. Names under `gen_ai.*` come from the OpenTelemetry semantic conventions for generative AI, which the spans use wherever a convention exists. Names that begin with `anthropic.` are specific to Anthropic. The spans track the conventions at commit `e57c543b`, dated September 24, 2026, and those conventions are still in development.

1. **Group by organization.** Use the string attribute `anthropic.organization.id`, which holds the organization ID.
2. **Group by workspace.** Use `anthropic.workspace.id`, also a string. It identifies the workspace that the work runs in. Spans can have these two attributes, so let your queries handle spans that lack them.
3. **Send the end user's ID.** The `user.id` attribute appears only if you supply a value. Put your end user's ID in the request's W3C `baggage` header.
4. **Look for `user.id` in the right place.** It is on the API span for the request, which is the span that the Claude API emits, and on the API spans beneath it. Turns are an exception to this rule.

**Warning:** do not use an email address as the end user's ID. To protect user privacy, the Claude API drops any `user.id` value that contains an email address. If your application identifies people by email, send a different identifier for them in the `baggage` header.